**Our whole Bedrock integration is built on Converse. Can we let a second model take over refused Claude turns there using Resumable Messages?**

Not through Converse. On Amazon Bedrock (bedrock-runtime), Resumable Messages and its refusal handling work through InvokeModel only, so those calls would have to move to InvokeModel. Check your deployment too: neither Amazon Bedrock nor Amazon Bedrock (bedrock-runtime) offers the feature in AWS GovCloud.

Everywhere it is offered, the feature is in beta (header `resumption-2026-10-08`). Besides the two Bedrock options, that covers the Claude API, Claude Platform on AWS, Claude Models on Google Cloud in both the Anthropic managed and Google managed forms, and Microsoft Foundry.